# Six misconceptions about upgrading self-hosted Claude Managed Agents

**"Any Claude Console user can set it up."** Self-hosted Claude Managed Agents needs access, which is requested through an Anthropic account team. A member of an organization that already has access signs in to the Claude Console and switches to that organization.

**"Troubleshooting always begins with moving to the latest release."** Confirming that you run the latest release is the first step, with one exception: it doesn't apply partway through an upgrade or a rollback.

**"The migration can run only once."** The migration, the database schema change that precedes server startup, is safe to repeat. After a failure, read the logs, fix the cause and start the new release again. If Kubernetes has already lost the migration log, rerun `helm upgrade` and read the log while Helm waits.

**"A Helm timeout cancels the migration."** The migration Job keeps running, and another `helm upgrade` restarts any unfinished index build. Check the log and the Job's status first. When the log is clean, a large database may only need more time, so rerun Helm after the Job finishes.

**"`servers of another release are still running` means a half-migrated database."** A migration refused this way changes nothing in the database. Repeat the upgrade from "Stop running work" with every server stopped, and allow 20 seconds for a server that didn't shut down cleanly.

**"`--force-conflicts` is the answer to any Helm conflict."** The flag is the fix when `.spec.replicas` is the only field in conflict, which happens after something besides Helm last changed the number of replicas.